**Does `fallbacks: "default"` throw a 400 if a fallback model can't do async tools?**

I know an explicit list does, so I figured the default behaves the same.

**Answer:** It behaves differently. Take a Claude Messages API request that has the wait tool, a running result (`status: "running"` on a `tool_result`) or a late result sent afterward for such a call. With `fallbacks: "default"`, server-side fallback passes over any fallback model that lacks async tool support and considers only the rest. The 400 error applies when you name the models in `fallbacks` yourself and one of them lacks support.

The skipping has a consequence to plan for: if no fallback model is left for the refusal's category, the refusal stands and your application has to handle it.